# How to build a lint-and-fix loop in Claude Code

This setup pairs a hook with a skill so that lint errors are detected automatically and fixed by your team's rules.

**Step 1: Run the linter from a hook.** A hook is a shell command, HTTP request, MCP tool call, LLM prompt, or subagent that Claude Code runs at a lifecycle event. Attach the linter to `PostToolUse`. The hook fires on its event without Claude deciding whether to run it.

**Step 2: Send the errors to Claude.** Have the hook return the linter's errors. Hooks run externally and cost zero context unless they return output, so the returned errors are what this hook adds to the session.

**Step 3: Write a `/fix-lint` skill.** A skill is instructions that Claude reads and follows, and this one holds your own rules for fixing the errors. A skill fits whenever Claude should decide how to apply the steps or the content is knowledge rather than a script, as with a debugging playbook, an API style guide, or a `/release` checklist.

**Step 4: Trigger the skill.** Type `/fix-lint`, or let Claude load it by matching its description to the task. Since Claude interprets the instructions, the fixes can vary from run to run.

Two other features affect context around this loop. Code intelligence, which connects Claude to a language server, loads diagnostics after file edits and symbol locations on lookup; its cost is low and it reduces file reads elsewhere. A subagent, when spawned, gets fresh context with its specified skills (or the parent conversation for a fork), isolated from the main session.